The canva-creator skill in Anthropic's small-business plugin stops Canva design generation immediately, with no retry, when it meets a second `RATE_LIMIT_EXCEEDED` in the same session or any `quota_exceeded` or daily-cap error. Claude reports which posts are generated and which remain, then offers the owner three options: switch to 1 candidate design per remaining calendar row, pause the campaign and resume in 60 minutes when quota refills, or stop generation and move on to captions. It waits for the owner's choice and does not loop on retries.